**Connector permissions load failure (Claude Enterprise)**

Connector permissions, the rules in Claude Enterprise custom roles that control connected apps and their tools, fail toward denying access and never toward granting it. If they briefly can't load, the member sees a banner reporting that connectors couldn't load, along with a retry. During that time, no blocked tool ever reaches the connected service.